Under the short title Pricing, Claude Platform publishes its full price list at https://platform.claude.com/docs/en/about-claude/pricing. The list includes batch discounts and prompt caching rates. Caching rates are worth looking up per model, because the price of a cache read differs from one model to another: it is 10% of the base input price on Claude Opus 4.8 ($0.50 per million tokens) and 5% on Claude Opus 5.6.